**Anthropic Human Review approval and blanket 404s on message reads**

Approval to turn off Anthropic Human Review is something an organization can cease to have, and that is one possible reason why every Safety Cases API message read (a request to read a flagged message) returns 404. A second possible reason is that Anthropic hasn't turned on message reads for the organization. Begin by checking your requests against the limits on message reads and trying again later. Raise these two causes with your Anthropic account team if the errors continue.